A tool list that stays current and expands along with the product is what Bird promises users of its Claude marketplace plugin. The reason Bird gives is how the tools are made: they are generated from the live API that also underlies Bird's own dashboard. On the same grounds, Bird claims that anything a user's account is able to do, Claude is able to do through the Bird plugin.